A business rule can fail review in two ways in Claude Code's code-modernization plugin: it may misdescribe the code, or it may describe something the code does today but should not. Both cases fall under one answer, "Wrong, or not wanted". A correct and wanted rule gets "Right", and one that calls for discussion gets "Not sure". Reviewers may skip the options and type a note, which is preserved as they worded it, and they may end the review whenever they like. These are the answer choices of the `modernize-review` command.